**Injection: content that lives for a single request**

Injection, in a preserved thinking audit, means appending a reminder, status line or token count to a user turn and then removing or rebuilding it on the next request. Once sent to the Claude API, that content belongs to the history recorded in the `signature` of the `thinking` blocks that follow. Taking it out or regenerating it is an edit to already-sent messages. On Claude Fable 5.1, Opus 5.5+ and the other preserved thinking models, the later reasoning is dropped or the request returns an error.